An events coordinator, Kwame, spends his day moving between an office, a car and a conference hall. He wants to hand Claude a vendor comparison in the morning and not be tied to one screen while it gets done.

Claude Cowork in the cloud, where sessions run on Anthropic's servers and follow his account, supports a three-step routine:

1. He starts the task on any surface, such as the web at claude.ai.
2. He opens the same session from another surface, such as his phone, to check progress, answer Claude's questions or redirect the work.
3. He picks up the finished output wherever he is.

Cowork on web and mobile is available on Pro, Max, Ultra and Team plans (in beta on Team), and on Enterprise plans when an owner enables it.